**Which Python Agent SDK message type should you listen for?**

A message loop in the Python Agent SDK receives several message types besides complete replies and final results. Match the need to the type.

**You want output to appear while it streams.** Listen for `StreamEvent`, the partial update message, available through `from claude_agent_sdk.types import StreamEvent`. It is opt-in: the loop receives it only if `ClaudeAgentOptions` has `include_partial_messages=True`.

**You want to caution users before a hard limit, or pause when one is hit.** Listen for `RateLimitEvent`. It fires on a change of rate limit status, such as `"allowed"` becoming `"allowed_warning"`, and a status of `"rejected"` is the cue to back off. The state lives in `rate_limit_info`, a `RateLimitInfo` object, next to the `uuid` and `session_id` fields.

**You want to empty the transcript view when the conversation starts over.** Listen for `ConversationResetMessage`. The SDK sends it when the conversation is swapped for a fresh one on a connection that stays up, with `/clear` as one trigger. This type needs Python Agent SDK 0.2.137 or later.

**You want to list work running outside the main turn.** Listen for `TaskStartedMessage`, emitted as a background task begins. A subagent launched by the Agent tool counts, and so do a Monitor watch, a remote agent and a backgrounded Bash command. The class name is unrelated to the `Task`-to-`Agent` tool rename. Since the class inherits from `SystemMessage`, an `isinstance` chain should test for `TaskStartedMessage` before testing for its parent class.